**Q: What does `/pre-meeting` actually take out of my CRM?**

The pre-meeting skill in Anthropic's Claude for Financial Advisors plugin pulls four kinds of information from the household record in a CRM such as Salesforce, Redtail or Wealthbox, once the client's identity is confirmed:

- Notes and insight-type fields, meaning freeform notes and comments.
- Household members and key dates: birthdays, RMD age, Medicare eligibility at 65 and Social Security decision points.
- Open tasks and action items from the structured task list.
- Service history, covering recent requests, complaints and referrals given.

This material feeds the client review prep document that the skill assembles for the advisor.